Sam, a line cook, used a home screen panel on his Android phone that asked Claude for recipe substitutions whenever he typed an ingredient. He has now deleted it and figures every question it sent went away too.

The panel was a widget made with Claude for Android, in beta on the Pro, Max, and Ultra plans. Tapping "Delete widget" in the menu at the top of the widget's page removes the widget, its artifact, and its copies on other devices. Requests the widget already sent to Claude are a separate matter. They are kept according to Anthropic's data retention practices, even after deletion. That includes safety checks, in which Claude checks what a widget sends out. The Claude Help Center article "How long do you store my data?" has more on retention.